# Anatomy of a Claude Code Hook Configuration

The plugin-dev plugin, also called the Plugin Development Toolkit, lives in Anthropic's GitHub repository anthropics/claude-plugins-official. Its hook-development skill includes a reference file, references/patterns.md, titled "Common Hook Patterns". The file presents common, proven patterns for Claude Code hooks and offers them as starting points for typical use cases. Among them are security validation, test enforcement, context loading, notification logging, MCP tool monitoring, build verification, permission confirmation and code quality checks.

The JSON configurations in these patterns share one layout. The top-level keys are event names, such as PreToolUse, PostToolUse, Stop, SessionStart or Notification. Under each event sits an array of entries, and each entry has a "matcher" and a "hooks" array. A hook in that array takes one of two forms: "type": "prompt" with a "prompt" string, or "type": "command" with a "command" string.

Security Validation illustrates the prompt form. It blocks dangerous file writes and is meant to keep writes away from sensitive files and system directories:

```json
{
  "PreToolUse": [
    {
      "matcher": "Write|Edit",
      "hooks": [
        {
          "type": "prompt",
          "prompt": "File path: $TOOL_INPUT.file_path. Verify: 1) Not in /etc or system directories 2) Not .env or credentials 3) Path doesn't contain '..' traversal. Return 'approve' or 'deny'."
        }
      ]
    }
  ]
}
```

Notification Logging illustrates the command form. It logs all notifications for audit or analysis by running a script, and it suits tracking user notifications or integrating with external logging systems:

```json
{
  "Notification": [
    {
      "matcher": "*",
      "hooks": [
        {
          "type": "command",
          "command": "bash ${CLAUDE_PLUGIN_ROOT}/scripts/log-notification.sh"
        }
      ]
    }
  ]
}
```